Root ownership, no write access for the group or for everyone, and a regular file in place of a symlink are the conditions that Claude Desktop's managed configuration must meet on Linux. The ownership and write rules cover the containing directory as well as the file. An administrator connecting Linux devices to Claude for Government should verify them on `/etc/claude-desktop/managed-settings.json` and on the directory that contains it.